A journalist writing about people who make software without programming wanted a sense of scale. Were ordinary users really building things by chatting with an AI, or was it a niche hobby for a few enthusiasts?

One figure she could cite came from Anthropic's June 25, 2025 announcement about Claude artifacts, the shareable apps, tools and games that users create by telling Claude their idea. Anthropic said that since launch, millions of users had created over half a billion artifacts. It described the range as running "from productivity tools to educational games." Because the count is Anthropic's own and was stated as of that date, her article attributes it that way: over half a billion artifacts, made by millions of users, according to Anthropic in June 2025.